Claude Duet (research preview) is proactive: it doesn't have to wait to be asked, and it can keep an eye on a person's work while they are away. That makes it possible to give Claude Duet a whole responsibility in place of a single task. The single-task request is "Draft replies to the emails that are waiting on me." The ongoing version is "Don't let anyone wait more than two days for a reply from me. Draft the replies and bring them to me to send."